The developer of a review console for a tutoring service stored one secret and expected it to open every screen. It lists events fine, and now she must plan access for safety cases, flagged messages, and everything else.

In the Compliance API, a credential's type and scopes (its granted permissions) determine what it reaches, so she maps each screen to a credential:

| Screen | Credential |
| --- | --- |
| Activity Feed (`GET /v1/compliance/activities`) | Any key with `read:compliance_activities` |
| Safety Case endpoints | Some Compliance Access Keys and Console Admin API keys |
| Reading a flagged message | An access token instead of a key |
| Remaining endpoints | A Compliance Access Key carrying the relevant scope |

Her working event list shows only that the key has the feed's scope. The flagged-message screen needs its own code path, since it authenticates with an access token.